**Setting `output_config.effort` for a first test**

`output_config.effort` holds the effort level for a Claude Sonnet 5.6 request. Java and PHP write it `outputConfig.effort`, while C# and Go write `OutputConfig.Effort`. Begin at `medium`, the default:

```json
{
  "output_config": { "effort": "medium" }
}
```

Use `low` as the starting point instead if your code ran without thinking. Then try several levels on your own tasks and compare quality and cost, because a level might not produce as much or as little thinking as it did on another model.